`claude_security_create_projects_enabled` marks a change to the Claude Security "Create projects" setting, which controls whether members may create Claude Security projects. The Claude Compliance API returns it from `GET /v1/compliance/activities` in the `updates` array of a `ClaudeOrganizationSettingsUpdated` activity. `current_value` is the value immediately after the change and `previous_value` the value immediately before. Null in either field means the setting is or was not set, so its default applies.

```json
{
  "type": "claude_security_create_projects_enabled",
  "current_value": null,
  "previous_value": false
}
```